The eligibility check and the eligibility mark are two parts of Enterprise Frontier Safeguards (EFS) setup that the whole-application path leaves out. That path, which is for Claude Platform, applies when you answer No to the question about your end users and you also hold the key and bucket. In that case one user profile covers the application, and you skip both the check and the mark. The user profile still has to be approved for your whole application.